**Questions and answers on hookify's `warn-sensitive-files` example**

*What kind of file is this?*
It is an example rule for hookify, a plugin in Anthropic's anthropics/claude-plugins-official repository. Hookify rules are markdown files whose settings sit in YAML frontmatter, the block fenced by `---` lines at the top.

*Which settings does the frontmatter contain?*
There are four simple fields and one list:

```yaml
name: warn-sensitive-files
enabled: true
event: file
action: warn
conditions:
  - field: file_path
    operator: regex_match
    pattern: \.env$|\.env\.|credentials|secrets
```

*How many conditions are there?*
Just one. It appears as an item under `conditions` and combines `field: file_path`, `operator: regex_match` and the `pattern` shown above.

*What does the pattern catch?*
A file path qualifies if it finishes with `.env`, has `.env.` within it, or includes either of the words "credentials" and "secrets".

*Where is the warning text defined?*
No frontmatter field holds it. The markdown body that follows the closing `---` is what gets shown when the rule matches.

*What does the warning say?*
Its heading is "Sensitive file detected". The line "You're editing a file that may contain sensitive data:" comes next, followed by four bullets: "Ensure credentials are not hardcoded", "Use environment variables for secrets", "Verify this file is in .gitignore" and "Consider using a secrets manager".

*Is a restart needed before a hookify rule applies?*
According to the hookify README, no restart is needed, and rules take effect on the very next tool use.